**Q: A colleague told me Anthropic's plugin-dev guidance prefers prompt hooks over bash ones for most things. True?**

A: Your colleague is correct. The hook-development skill in the plugin-dev toolkit advises focusing on prompt-based hooks for most use cases in Claude Code plugins and reserving command hooks for performance-critical or deterministic checks. A prompt-based hook uses LLM-driven decision making, while a command hook executes a bash command. The skill's prompt-based example looks like this:

```json
{
  "type": "prompt",
  "prompt": "Evaluate if this tool use is appropriate: $TOOL_INPUT",
  "timeout": 30
}
```

One limit applies: the skill lists Stop, SubagentStop, UserPromptSubmit and PreToolUse as the events that support prompt-based hooks.